The asset-comps workflow in Anthropic's `anthropics/life-sciences` GitHub repository includes a synthesis phase, numbered Phase 3, whose job is to turn research findings into a competitive map for a drug asset. The map's organizational framework is chosen according to how the disease in question is treated. Three frameworks are available: by line of therapy, by patient segment and by mechanism class. The instructions for this phase are kept in `asset-comps/references/03-synthesis.md`.